Subtitling a long documentary means a large conversation, and the translation tool's developer wants small requests back immediately after a backup model answers. Finishing the film on that backup model is acceptable.

On the Claude API, message threads (beta header `message-threads-2026-08-12`) allow a new thread on the fallback model. Take the `model` value from the `fallback_message` entry in `usage.iterations`, omit `fallbacks`, and send the full conversation, including the fallback response and the next message. Keep the `server-side-fallback-2026-07-01` header. The key fields are:

```json
"model": "<model from the fallback_message entry>",
"thread": {"type": "create"}
```

The API stores this thread right away, and it remains on that model. Choose parameters that the fallback model accepts. The fallback attempt might have used settings other than the ones you sent, so values copied from the original request could be rejected.